**Can any company building on Claude pass zero data retention along to its customers?**

*I figured it was a checkbox open to everyone, on every model.*

It's narrower than that. Offering zero data retention (ZDR) to your customers ("end customers") is for companies that run those customers' requests on Claude models that require data retention. Only some companies can offer it, and it covers certain models only.

For promptable offerings, where people using your product can direct or prompt the model, two things are required: you accept the terms, and you check which end customers are eligible. Neither replaces the other, because not every end customer qualifies. To learn whether your company can offer it, look for the terms in Anthropic's Verification Portal, and ask your account team if they aren't shown there.